Any header name beginning with `Proxy-` is off limits for the Claude Tag Bundle credential type that adds HTTP headers to Claude's requests. Eight individual names are barred too: `Upgrade`, `Trailer`, `TE`, `Keep-Alive`, `Connection`, `Transfer-Encoding`, `Content-Length` and `Host`. A developer filling in `headers` through the Claude Tag API (beta, Claude Enterprise organizations only) must avoid all of them. The credential type in question is `bearer`.